Three staff members have asked Fatima, the Owner of a nonprofit's Claude Team plan, to let Claude reach their shared document service. She wants to open it up to everyone at once and also use it herself.

On Claude Team and Enterprise plans, an Owner does this from the connector's page in the Connectors directory; a connector is the link between Claude and an outside service. Fatima selects **Connect for your team** or **Make available to org members**, which adds the connector for everyone in the organization. If the page has an **Admin** menu, the option is found there.

That step doesn't sign her in personally. To use the document service in her own chats, Fatima then connects her own account with **Connect to Claude** or **Add**, whichever the page shows. Members likewise connect with their own accounts.